Four changes sped up a customer-email drafter on the Claude API. Three were free, while the fourth shaved seconds and raised the bill. The developer's instinct is to flip all four on and measure once.

Bundling them would bury the price of the fourth inside the total. A measured latency search, which compares many speed changes on an eval, calls a kept change that costs quality or money a trade. The combinations, meaning sets of changes switched on together, treat trades separately. One combination holds every kept change that is not a trade, here the three free ones. Each trade is then added to that set in turn, one at a time. For the email drafter this yields a row with three changes and another row with those three plus the paid one, so the trade can be judged by itself.